A local (stdio) MCP server used in a Code session of Claude Desktop on third-party (3P) can connect to any host that the network lets through. So can a hook that runs a command, and so can a Claude Code mod. All three run outside Claude Code's sandbox, which means that leaving a host out of the egress allowlist `allowedEgressHosts` doesn't keep them from reaching it.